The address `https://bedrock-mantle.{region}.api.aws/anthropic` stays the same in every language when a standard Anthropic SDK client calls Claude in Amazon Bedrock with a bearer token, the only authentication that this route supports. What varies is the name of the option that holds it. Java and Rust use the methods `.baseUrl()` and `.base_url()`. Go wraps the address in `option.WithBaseURL()`. C# writes `BaseUrl`, PHP writes `baseUrl`, and TypeScript capitalizes the last three letters in `baseURL`. Python and Ruby share the snake-case form `base_url`.